Which answer belongs to which lookup? A laundromat chain's Python agent fetches records for detergent and dryer belts, and its developer labels each returned record with the product code, hoping that is enough to match them up.

The Claude API links them with a different value. Every `tool_use` block (a call that Claude asks the program to run) has an `id`, and the `tool_result` block answering it repeats that value in `tool_use_id`. In Python it is `block.id`, distinct from the record code in `block.input["id"]`.

```python
results = [
    {
        "type": "tool_result",
        "tool_use_id": block.id,
        "content": RECORDS.get(str(block.input["id"]), "Not found"),
    }
    for block in response.content
    if block.type == "tool_use"
]
messages.append({"role": "user", "content": results})
```

`RECORDS` is the lookup dictionary. All results for one response travel together in one `"user"` message, as in Anthropic's inventory agent for `claude-opus-5-6`.